**Reference notes: three agents OpusClip was building toward**

OpusClip is an AI video clipping platform whose ten-person B2B revenue team uses Claude Code to build its own tools for call intelligence, renewal automation and customer dashboards. According to its Claude Code case study, the team was actively building toward three proactive agent use cases: reply triage, pre-call research and account-health monitoring. A proactive agent acts without waiting for a person to run a command. The notes below describe planned behavior, since the three agents were still in progress.

**1. Campaign reply triage agent**
- Input: replies that come in from campaigns.
- Action: it classifies the intent of the replies.
- Output: draft responses written in the voice of each AE (account executive).

**2. Pre-call research agent**
- Input: new calendar events, which the agent listens for.
- Output: a brief dropped into the meeting itself.
- Timing: 12 hours before the meeting happens.

**3. CSM account-health watcher**
- Named for: CSMs, or customer success managers.
- Input: three kinds of data, namely usage, support and CRM (customer relationship management) data.
- Action: it monitors that data continuously.
- Output: churn risk or expansion opportunity, surfaced before either side has asked.

The agents differ in what sets them off. The triage agent responds to an inbound reply, the research agent to a new calendar entry, and the watcher to what it finds in ongoing account data. Of the three, the pre-call research agent is the one described with a fixed lead time.